An agency maintains hundreds of client website plugins with a bug-fixing agent on the Claude API. To pick a model, its developer sorted the price list by token rate and kept only the bottom rows.

Per-token price lists do not predict how models rank on a real workload. The unit that counts is cost per completed task, measured on the application's own traffic, and the candidates should include a larger Claude model at reduced effort (effort is the setting that trades cost for intelligence).

One Anthropic coding subset shows how close the result can be. A model with twice the token prices of the tier below it, run at `low` effort, matched that lower model at its default effort for about 7% more per solved task. That figure is directional, so the agency runs each candidate on its own bug tickets and compares cost per fixed bug.